The `scripts.run_loop` script in the skill-creator skill, part of Anthropic's claude-plugins-official GitHub repository, handles the full loop for optimizing a skill's description automatically. It splits the eval set of test queries into 60% train and 40% held-out test. It evaluates the current description by running each query 3 times to get a reliable trigger rate, then calls Claude to propose improvements based on what failed. Every new description is re-evaluated on both train and test, and the loop iterates up to 5 times.